**Project instructions ignored on a cloud provider**

The team that Sofia leads keeps its coding conventions in an AGENTS.md file at a robotics firm that reaches Claude through Google Vertex AI. On their older Claude Code install the file seemed to have no effect, so developers pasted its contents into the first message of every session.

Updating Claude Code removes the need for pasting. Version 2.1.281, released September 23, 2026, extended AGENTS.md support so that it also works on Amazon Bedrock, Google Vertex AI, Microsoft Foundry and LLM gateways, and in sessions with telemetry disabled. Sofia's Vertex AI setup is on that list, as is the setup of a sister team that routes through an LLM gateway. Each developer can run `claude --version` to check the installed version, and update if it is older than 2.1.281.